**Q: Our latest org plugin release was bad and I need to go back. I figure Claude Desktop only takes higher version numbers, so do I have to republish the old files under a bigger number?**

No, the number doesn't need to go up. For a plugin in the system-wide `org-plugins/` directory of Claude Desktop on 3P, you roll out a change by updating the plugin's files and changing the `version` string in `version.json`. Users get that change at their next launch, even if the new version is lower than the one before.

To go back, restore the earlier files and set `version.json` to the earlier string, for example moving from `{"version": "1.2.3"}` to `{"version": "1.2.2"}`. Claude Desktop delivers the older release when each user next launches the app.